**Messages you can leave alone when moving to per-role types**

When a Claude message is written inline with its role spelled out, the SDK releases for API version `2026-10-21` accept it unchanged. That holds in Python SDK v2 and in TypeScript SDK v1:

```python
{"role": "user", "content": "Hello"}
```

```typescript
{ role: "user", content: "Hello, Claude" }
```

Python type hints can also stay. Both `MessageParam` and `BetaMessageParam` remain usable there, for example as `list[MessageParam]`.